Renters using an apartment-hunting agent on the Claude API rarely hit an extreme delay, yet an ordinary search still feels leisurely. The developer added a task timeout above what healthy searches need, and the median time didn't move.

A stop set at that level rarely changes typical latency, since it guards the worst case. Two prompt changes aim at the typical task as well as the slowest ones: telling Claude that time matters, and showing it the elapsed time. The clock is appended after the newest user message, against any limit, without rewriting earlier content.

Anthropic's cost-optimization documentation gives the recipe, the placement and a measured effect. Those figures don't carry over to a placement that differs from the measured one, so a developer who places the clock differently has to time it directly. An eval is needed too, because pressure to finish can cost quality.